Slide outlines in a Ruby presentation builder are produced when Claude calls a tool, and the whole outline travels as that tool's input. Users see a frozen preview meanwhile, so the developer wants to show the input growing. She needs to know which streamed events contain it.

The class to check for in the Anthropic Ruby SDK is `Anthropic::Streaming::InputJsonEvent`. Each such event has a `partial_json` value, a fragment of the tool input. It is read inside `stream.each` on a new stream created with `tools:`; in this code, `tools` holds the app's tool definitions.

```ruby
stream = client.messages.stream(
  model: :"claude-opus-5-6",
  max_tokens: 64000,
  tools: tools,
  messages: [{ role: "user", content: "Outline ten slides on urban beekeeping" }]
)

stream.each do |event|
  print(event.partial_json) if event.is_a?(Anthropic::Streaming::InputJsonEvent)
end
```

These are only fragments. The parsed input is found in `stream.accumulated_message`.